# Glossary: eligibility terms in Enterprise Frontier Safeguards for platforms

These terms apply to a platform, meaning a company that serves Claude to its own customers and offers some of them Enterprise Frontier Safeguards (EFS). EFS isn't open to every customer, so onboarding includes establishing who is eligible.

**Approved criteria.** Eligibility criteria of the platform's own that Anthropic has approved in writing. A platform that has them tests the customer against them before anything else, and records three things: the criteria, the date, and the result.

**Direct agreement.** An agreement between the customer and the platform. When a customer meets the approved criteria and also has this agreement, the platform can mark them as eligible without consulting the eligibility list.

**Eligibility list.** Anthropic's list, which the platform also checks when a customer falls short of the approved criteria. Platforms whose customers apply directly to Anthropic don't receive it.

**User profile.** The record for a customer on Claude Platform. The customer's requests carry its ID.

**Mark.** The platform's statement that a customer is eligible, placed on the user profile. Anthropic takes it in place of its own verification, so on Claude Platform the platform neither creates nor sends an EFS verification link for a marked customer.

**Verification Portal.** The site at https://portal.anthropic.com. The Claude Console might display a link to it when a user profile is added or marked. For a customer the platform marked, that link isn't needed.

**Direct application.** The path a platform follows when Anthropic has told it that its customers apply to Anthropic themselves. The platform does no marking. Every customer on this path must hold their own bucket and key, and each one reviews their own Safety Cases.